**Review: an onboarding note on skill sync in Claude Code**

A teammate drafted this note for new developers about how skills, the packaged knowledge and workflows enabled in a Claude account, reach Claude Code:

```
1. Sign in to Claude Code any way you like; your skills will load.
2. Account changes appear after you restart Claude Code.
3. Sync may overwrite the skills in your Claude account.
4. Sync cannot be turned off.
```

**Line 1 needs conditions.** Skills load in Claude Code in the terminal when you sign in with the same Claude account in which they are enabled, and only on v2.1.273 or later. A session signed in with an API key gets no synced skills, and neither does one running on a cloud provider such as Amazon Bedrock. It is also worth stating what loads: skills enabled in your Claude settings, which covers ones you created or turned on as well as ones an owner provisioned for the organization.

**Line 2 is incomplete.** A sync does happen when a Claude Code session starts, but Claude Code also checks for changes about every 10 minutes afterward. Restarting is not the only way to pick up an update.

**Line 3 is wrong.** The sync runs in one direction. It reads from your Claude account and never changes anything there, so the warning should be removed.

**Line 4 is wrong.** Developers who don't want account skills in their terminal can set `syncClaudeAiSkills` to `false` in their Claude Code settings, which stops the skills from syncing.

Please revise all four lines before circulating the note.